A startup's only backend developer is paged about her Zoom integration and has one clue, which is how the failure looks from outside. She needs to turn that symptom into a place to look.

The fast decision tree in the Zoom plugin's WebSockets runbook, written for the partner-built Claude plugin, covers three symptoms. When the connection is refused or closed, the candidates are an invalid token, a wrong URL, or a subscription config issue. When the client is connected but no events arrive, either the wrong events were selected or no triggering activity has occurred. When events come in storms or as duplicates, the cause is missing dedupe or idempotency logic, the code that keeps a repeated event from being acted on twice.

If her service is connected and quiet, she reviews the selected events and then triggers one.